A reader scanning a summary should be able to judge from an entry alone whether it deserves a closer look, with no need to open the underlying thread, email or file first. Each item therefore has to carry sufficient context of its own. Claude receives this requirement from the digest skill, which belongs to the Enterprise Search plugin in Anthropic's GitHub repository anthropics/knowledge-work-plugins and produces daily or weekly digests of connected sources.